# Worked example: deleting a Claude Code background session with a hook-created worktree

A developer has two hooks. `WorktreeCreate` builds each isolated working copy, and `WorktreeRemove` deletes it but exits 1 when it finds uncommitted work. A background session runs in `feature-auth`, and the worktree still contains files.

Deleting a background session is one trigger for `WorktreeRemove`. The interactive triggers are choosing removal at the exit prompt, leaving an unnamed session that has no changed or untracked files, which involves no prompt, and asking Claude to remove the worktree with the `ExitWorktree` tool. The background route adds checks of its own.

**First attempt: `claude rm`.** The worktree holds files, so the command keeps both the session and the worktree, and the hook is not run. For a worktree with files in it, only a delete confirmed in agent view runs the hook.

**Second attempt: confirming in agent view.** Claude Code verifies the stored worktree path before calling the hook. A path that is a symlink, or that passes through one below the repository root, is refused. This path is clean, so the hook runs, finds uncommitted work, writes `uncommitted work in feature-auth` to stderr and exits 1 without deleting anything.

**Result.** The hook exited non-zero and the directory still exists, so the removal fails and the session stays along with the worktree. Agent view shows a refusal message with three pieces of information: how the hook ended, here `exited 1`; the start of the hook's stderr; and whether deleting the session again would remove the directory anyway. The developer reads that last part before retrying.